To label a quarter correctly across an earnings preview's title, headers, tables and references, one approach is to copy it from the name of the earnings call: "Walmart Q4 FY2026 Earnings Call" means Q4 FY2026. The call name comes from `get_earnings_from_identifiers` or `get_next_earnings_from_identifiers`, and an ambiguous name is checked against the period labels that `get_financial_line_item_from_identifiers` provides. The S&P Global plugin's `earnings-preview-single` skill prescribes this procedure as its Fiscal Quarter Rule.